A firmware-testing agent at a thermostat maker clones one repository and otherwise works offline. Cutting off the network breaks the clone, yet opening the whole internet is far more than the job requires.

Self-hosted Claude Managed Agents has a middle setting: `egress.mode: gateway` in `cma-values.yaml`. Sandboxes then reach your servers, the dispatcher and, through the egress gateway, only the hosts that you list. Keep the list to hosts the commands need, which here means the Git host. Each entry carries risk, since code in a sandbox can send data to any listed host that accepts uploads, and a Git host is one of those.

Leave `api.anthropic.com` off the list. These sandboxes don't need it, because the server makes the model calls. Listing it would let code that brings a Developer API key of its own send data out through it.